A repository address and a token are the two required values for bringing GitHub code into a Claude Managed Agents (beta) session. They are sent as `url` and `authorization_token`. With no `mount_path`, the repository is mounted at `/workspace/<repo-name>`, and with no `checkout`, its default branch is used. The minimal object has type `github_repository` and goes in the `resources` array of CreateSession:

```json
{
  "type": "github_repository",
  "url": "https://github.com/owner/repo",
  "authorization_token": "ghp_..."
}
```